**Labelling a Messages request with a chat ID for tracing (Anthropic TypeScript SDK)**

*First week building a support bot on Claude. Each chat has an ID in our system, and I'd like the traced request to carry it. Where do I put that?*

Use the second argument of `client.messages.create`. The first argument is the object with `model`, `max_tokens` and `messages`. The one after it holds request options, and there the OpenTelemetry setting `conversationId` goes under `openTelemetry`:

```typescript
const message = await client.messages.create(
  {
    model: "claude-opus-5-6",
    max_tokens: 1024,
    messages: [{ role: "user", content: "Where is my order?" }],
  },
  { openTelemetry: { conversationId: "conv_42" } },
);
```

Swap `"conv_42"` for your chat's ID. These options belong to this one call, so pass them on every call you want tagged.